**Timeline of a Zoom Video SDK session in a React Native app**

The `zoom-video-sdk-react-native` skill, part of the partner-built Zoom plugin in the anthropics/knowledge-work-plugins repository, condenses the life of a Video SDK app into one line:

```
init -> listeners -> join -> helpers -> leave -> cleanup
```

**Stage 1, init.** Initialization opens the sequence.

**Stage 2, listeners.** Event listeners come second, ahead of the join. The skill holds that robust UI state requires an event-driven design, and its Event Handling Pattern example routes event listeners to the app's state.

**Stage 3, join.** The app enters the session. What it joins is a Video SDK session, which according to the skill is a different thing from a Zoom Meeting and uses a session token. The Session Join Pattern example is described as a tokenized join flow.

**Stage 4, helpers.** After joining, the app works through the SDK's helper-based APIs.

**Stage 5, leave.** The app exits the session.

**Stage 6, cleanup.** Cleanup is listed as its own final stage, separate from leaving.

The order places three of the six stages, init, listeners and join, before any helper stage, and two of them, leave and cleanup, after it. The skill expands on this sequence in its Lifecycle Workflow concept page, `concepts/lifecycle-workflow.md`, which is the first of its quick links and the second entry, after SKILL.md, in the "Start Here" list of its documentation index.